**Migrating from the Claude API to Google Cloud (Anthropic managed)**

*We run a German and Japanese product on the Claude API, part of it on the Messages API and part on Managed Agents. Procurement is moving us to Claude Models on Google Cloud (Anthropic managed). What language coverage changes?*

The multilingual coverage stays the same. Claude Models on Google Cloud (Anthropic managed) matches the Claude API here: multilingual support is Available through the Messages API and through Managed Agents, for all models in each case. Both parts of your product keep a listed route for German and Japanese.

Confirm the words in parentheses before the move. The similarly named Claude Models on Google Cloud (Google managed) lists multilingual support only through the Messages API, with no Managed Agents entry.